**Is Keswick Drives a real company? I came across the name in Anthropic's cwc-workshops repo.**

No. Keswick Drives is fictitious, like all companies and financials in Deal Desk, a workshop sample in Anthropic's cwc-workshops GitHub repository. Deal Desk is a chat-first app over a multi-agent M&A research team, built on the Claude Managed Agents API. The name comes from a seed memory entry, `production-ready-agent/seed/memories/keswick.md`, titled "Keswick Drives - PASSED (2025)". It describes a variable-frequency drive OEM with $28M in revenue. The entry is one of the prior-deal lessons that the app's coordinator agent, which delegates to four research sub-agents in parallel, reads from a memory store.